An SDK upgrade can conflict with an older Claude model on Amazon Bedrock. Consider a PHP service that uses a model from before Claude 4.7. Moving the Anthropic PHP SDK to 1.0.0 or above makes its requests carry API version `2026-10-21`, which Bedrock takes for Claude 4.7 and later only. As long as the service keeps the older model, it stays on the 0.x line through the version constraint `^0.61`:

```bash
composer require "anthropic-ai/sdk:^0.61"
```